**Remove Federation Rule Workspace (Claude API, beta Organization endpoints)**

Remove Federation Rule Workspace is one of the Claude API's beta Organization endpoints. Its path carries two IDs, one for the federation rule and one for the workspace being removed from it:

```
DELETE /v1/organizations/federation_rules/{federation_rule_id}/workspaces/{workspace_id}
```

The endpoint requires an OAuth access token that has the `org:admin` scope. Such a token comes either from `ant auth login --scope org:admin` or from a workload identity federation rule. Admin API keys are not accepted on this endpoint.